Before a Claude Managed Agents session can look into a bug in a GitHub project, it needs that project's code. A Go program supplies it by mounting the repository while calling `client.Beta.Sessions.New`. The mount is expressed as a union value with `OfGitHubRepository` filled in, collected in a slice of `anthropic.BetaSessionNewParamsResourceUnion`. That slice is then assigned to `Resources` on the session parameters, `anthropic.BetaSessionNewParams`.

```go
resources := []anthropic.BetaSessionNewParamsResourceUnion{
    {OfGitHubRepository: &anthropic.BetaManagedAgentsGitHubRepositoryResourceParams{
        URL:                "https://github.com/org/billing",
        MountPath:          anthropic.String("/workspace/billing"),
        AuthorizationToken: "ghp_your_github_token",
    }},
}

session, err := client.Beta.Sessions.New(ctx, anthropic.BetaSessionNewParams{
    Agent:         anthropic.BetaSessionNewParamsAgentUnion{OfString: anthropic.String(agent.ID)},
    EnvironmentID: environment.ID,
    Resources:     resources,
})
```